**Expo connector (Claude marketplace)**

The Expo connector is an entry on the Claude marketplace, where an "Add to Claude" option attaches it to Claude. Its listing describes its job as developing, verifying, deploying and monitoring mobile apps, along with the software around those apps, using Expo. The listed features fall into six groups: devices, builds and submissions, CI/CD workflows, observability, store feedback and docs.